**Waiting for the last word from Claude**

A smart-home panel shows one line each morning about whether laundry can dry outdoors. Intermediate steps, such as Claude requesting a forecast, never reach the screen, so the Go developer wants a single call that comes back when the answer is ready.

The beta tool runner in the Anthropic Go SDK handles the tool use loop automatically, and its `RunToCompletion` method suits this one-shot use. With `runner` already created by `client.Beta.Messages.NewToolRunner`, the code is short:

```go
message, err := runner.RunToCompletion(context.Background())
if err != nil {
    log.Fatal(err)
}
```

The call runs until Claude produces a final response. After the error check, `message` is a `*BetaMessage`, and the panel's text is read from its `Content`. A program that needs each message along the way can use the runner's `All()` iterator or `NextMessage()` instead.